Automation that runs Claude Code with an API key fails once the organization's admin has disabled keys, because the API rejects the key that Claude Code sends. The person who can change this is the organization admin, and the place is the Console. A user whose automation depends on a key should ask that admin to switch API key authentication on again.